Priya supports a desktop coding tool built on the TypeScript Agent SDK. Users write in to say that the speed setting they expected is not in effect, and she currently answers by asking each of them a list of questions about their setup.

The SDK's initialization message, `SDKSystemMessage` (`type: "system"`, `subtype: "init"`), has two optional fields for this. `fast_mode_state` reports the session's fast mode state. When something blocks fast mode, `fast_mode_disabled_reason` names the check that blocked it. Priya's team can log both values and attach them to support tickets:

```typescript
if (message.type === "system" && message.subtype === "init") {
  console.log(message.fast_mode_state);
  if (message.fast_mode_disabled_reason) {
    console.log("Blocked by:", message.fast_mode_disabled_reason);
  }
}
```

`fast_mode_disabled_reason` requires Claude Code v2.1.219 or later. Because the SDK version tracks the bundled Claude Code version by patch number, that corresponds to Agent SDK v0.3.219 or later.